`ccr_agent_proxy_profile_created` is the Compliance API activity that records the creation of a Claude Code agent proxy profile. Such profiles are named, reusable bundles of access policy, and administrators bind them to parts of the organization. The activity identifies the new profile in three ways: `profile_id` is its ID, such as "capp_01HX..."; `display_name` is the display name it had at creation time; and `slug` is a URL-safe identifier that is unique within the organization.